"Every time a new mobile game goes into production, I want our setup script to generate a fresh key for calling Claude," says the platform lead at a game studio. He has already automated workspace setup in the studio's Claude Console organization and is hunting for the matching request that mints a key.

No such request exists. The Admin API, Claude Platform's programmatic interface for members, workspaces, invites, and API keys, cannot create API keys. New keys are created in the Claude Console at https://platform.claude.com/.

His setup process therefore splits in two. The script keeps managing workspaces and their members through the Admin API, and a person whose role can manage API keys (`developer` or `admin`) creates each game's key in the Console. Once the key exists, the script can read it, rename it, or change its status through the Admin API.